**Running an MCP tool directly in Claude Code or the Claude app**

*Q: I connected my MCP server and expected to fire off `book_room` from a menu like a command. It isn't there. Is my server broken?*

Probably not, because MCP tools don't work as commands. Claude Code and the Claude app can each connect to your server and ask for a list of everything on it, and the tools on that list go to Claude. You can ask Claude to use `book_room`, but you can't run it yourself like a command. What shows up in menus are the server's resources (data such as a document) and prompts (saved messages). From those menus you can attach a resource to a message or send a prompt instead of typing it out.